New Go code for Sonnet 4.6 or Opus 4.6 should request adaptive thinking, the Claude API mode that leaves the timing and amount of internal reasoning to Claude. The alternative, a fixed token budget for thinking, is deprecated on this pair of models, though it has not been removed from them as it has from Sonnet 5+ and Opus 4.7+. In the Anthropic Go SDK, the deprecated budget form is the helper `ThinkingConfigParamOfEnabled(budgetTokens)`, and the preferred form is `anthropic.ThinkingConfigParamUnion{OfAdaptive: &adaptive}`, where `adaptive` is an `anthropic.ThinkingConfigAdaptiveParam`.